When a Terraform configuration needs only one kind of Anthropic rate limit, such as the entries for model groups or for web search, it can filter by group type. The choices are "batch", "files", "model_group", "skills", "token_count" and "web_search". The chosen string goes in the `group_type` argument of the `anthropic_rate_limits` data source, part of the Anthropic Terraform provider (public beta), and the argument may be left out.

```hcl
data "anthropic_rate_limits" "search" {
  group_type = "web_search"
}
```